**Making setup run on Helm when you bring your own CA**

An install that uses your own certificate authority (CA) needs an extra argument to run setup when a change is applied to a Claude Enterprise MCP tunnel on Helm. This covers cases other than a failed first install or a failed upgrade, and the release remains installed throughout. After a failed upgrade, the release likewise stays, and the same `helm upgrade` is simply repeated. The extra argument goes directly after `-f values.yaml` and is:

```bash
--set setup.force=true
```